**Anthropic says it needs "valid legal process" before giving user information to the government. What actually counts as that?**

The examples that Anthropic gives are a validly issued subpoena or a validly issued warrant. Either one is the kind of legal process that Anthropic requires before it discloses information about its customers or end users in response to a government request. The word "validly" matters, because Anthropic evaluates each request to make sure it is legally valid.

Anthropic makes an exception to this requirement in emergencies. When it believes that an emergency may result in imminent physical harm or death, and that handing over the information without delay may avert it, Anthropic will disclose the information without such process.